**Entry points seen in testing can be hidden for others**

A global entry point, the tool mark that lets Claude list an MCP App on the Artifacts page, can show up for the developer during testing and stay hidden for other people. One example is a server that the developer adds by URL and that also has a Community listing. The developer keeps the entry point on the connector added by URL. Anyone who installs the Community listing gets no entry point.